`vault_not_found_error` (a missing vault), `vault_archived_error` (an archived vault) and `environment_archived_error` (an archived environment) have the same consequence for a Claude Managed Agents (beta) scheduled deployment. The cron trigger writes a failed deployment run and the deployment is paused. To recover, either fix the resource or update the deployment to reference another one, and then unpause it. The final step in the Python SDK is shown here.

```python
# after fixing or replacing the environment or vault
client.beta.deployments.unpause(deployment.id)
```